Tomás, a controller at a freight company, has 1,000 numbered purchase orders and needs to test 25 of them, spaced evenly through the list. He wants to know which item numbers to pull.

The audit-support skill in Anthropic's finance plugin (knowledge-work-plugins repository) calls this systematic selection and gives the method in three steps. Calculate the sampling interval by dividing population size by sample size. Choose a random starting point within the first interval. Then select every Nth item from that start, where N is the interval.

The skill's illustrative example matches his numbers. A population of 1,000 and a sample of 25 produce an interval of 40. With a random start at item 17, the selected items are 17, 57, 97, 137 and onward. The skill cautions that periodic patterns in the population could bias the results.